**Am I right that the august connector can archive segments, and that it has only a couple of tools for organizations?**

Yes on both counts. The august connector for Claude works with digital twins of a company's users and can send surveys to whole segments of them. It lists five segment tools: `create_segment`, `get_segment`, `get_segment_members`, `list_segments` and `archive_segment`. The last of these is the archiving tool you have in mind. For organizations there are exactly two tools, `create_organization` and `list_organizations`. Note that `get_segment` and `get_segment_members` are distinct tools, and `list_segments` is the plural listing tool for segments.